Before approving a new storage setup, the architect at a veterinary appointment-booking service wants to read every permission that Anthropic will hold in the company's AWS account. She also wonders whether she can simply launch what she reads.

For Enterprise Frontier Safeguards (EFS) on Claude Platform, Anthropic publishes a reading copy of its Amazon S3 CloudFormation template, `customer-bucket-setup.yaml`. It shows what a stack creates: a single bucket for retained data, transcripts and review files, the KMS key that encrypts it, and seven IAM roles that Anthropic assumes. Each role's full policy is visible, which suits her review.

She must not deploy that copy, even though its header explains how to deploy. It has `o-xxxxxxxxxx` where Anthropic's AWS organization ID belongs, and a setup made from it fails **Test setup**. The file to deploy is the one that the Claude Console gives.